**When `recommended_model` appears in a Claude Fable 5 refusal**

`recommended_model`, a field of `stop_details` that names a model to retry directly, is populated in one situation only. The Claude Fable 5 request must have had `fallbacks` configured through the server-side fallback beta, and the fallback must have failed to execute. A plain classifier block, where a safety check stops a request that has no fallbacks configured, comes back without the field.